While compositing several speakers into one picture for a webinar tool, a developer needs to know how big each incoming frame is, whether it is turned, and what time it belongs to. The Zoom Video SDK's frame class, `YUVRawDataI420`, answers all three, as listed in the raw video capture example of the partner-built Zoom plugin in anthropics/knowledge-work-plugins. `GetStreamWidth()` and `GetStreamHeight()` give the frame width and height as `unsigned int`. `GetRotation()` also returns `unsigned int`, with a value of 0, 90, 180 or 270. `GetTimeStamp()` returns the frame timestamp as `unsigned long long`. The example reads the dimensions on every frame and compares them with stored values to detect a resolution change:

```cpp
int width = data->GetStreamWidth();
int height = data->GetStreamHeight();
if (width != m_width || height != m_height) {
    m_width = width;
    m_height = height;
}
```